**Reading ELBO curves to diagnose a stalled model**

To see how an scvi-tools model progresses epoch by epoch, plot `model.history['elbo_train']` and `model.history['elbo_validation']` on one matplotlib chart, with the epoch on the x axis and ELBO on the y axis. Pair that check with a longer run, `model.train(max_epochs=400)`. Both steps are recommended for non-converging training, a problem put down to too few epochs, poor hyperparameters or issues in the data, by the scvi-tools troubleshooting guide that Anthropic includes in its Bio-Research plugin in anthropics/knowledge-work-plugins.